`autoUpdate`, set to `false` on a plugin marketplace entry in Claude Code's managed settings, keeps that marketplace from updating by itself:

```
"autoUpdate": false
```

This became relevant with Claude Desktop v20.24353.0 (2027-01-05), which made marketplaces listed in those managed settings update by themselves in Code sessions for third-party (3P) deployments. Pinning a commit is the other way to prevent the updates.